During a Model Context Protocol (MCP) discussion, a developer named Renée was treated in a way she believes broke the project's behaviour rules. She knows which group maintains those rules, so she starts drafting a detailed account to send to it for a ruling.

The MCP Governance Working Group is the wrong recipient for that account. It maintains the Code of Conduct text and the adjacent reporting and escalation documentation, but receipt, investigation, and adjudication of individual incident reports are not within its purview. Its connection to incidents is meant to be indirect. The group's near-term goal is to receive aggregated, anonymized trend reports from whoever performs incident handling. Once the Code of Conduct reporting and handling path is formalised, the body that handles individual incidents will share such trend reports with the group, which will use them to inform policy revision.